**Fetching a skill with a gcloud access token**

With gcloud application-default credentials, a developer can look up a Claude skill by passing the printed access token as a Bearer value in the `Authorization` header. The project and the workspace are named in the URL path through `ANTHROPIC_GOOGLE_CLOUD_PROJECT` and `ANTHROPIC_GOOGLE_CLOUD_WORKSPACE_ID`:

```bash
curl https://claude.googleapis.com/v1/projects/$ANTHROPIC_GOOGLE_CLOUD_PROJECT/locations/global/workspaces/$ANTHROPIC_GOOGLE_CLOUD_WORKSPACE_ID/invoke/v1/skills/$SKILL_ID \
    -H 'anthropic-version: 2026-10-21' \
    -H "Authorization: Bearer $(gcloud auth application-default print-access-token)"
```

This request is the Google Cloud (Anthropic managed) form of Get Skill.